Freeing only a small number of tokens is a poor trade when doing so invalidates the cached prompt prefix and triggers cache write costs. Tool-result clearing in the Claude API (edit type `clear_tool_uses_20250919`, beta `context-management-2025-06-27`) causes that invalidation whenever it fires, so it provides a floor on how much gets removed per firing. The floor is the `clear_at_least` parameter, written inside the edit in Python as follows for a 10,000-token minimum:

```python
"clear_at_least": {"type": "input_tokens", "value": 10_000},
```